**If my app posts into Zoom chat through the Team Chat API, everyone will see it came from an app account, right?**

Not with that API. The Zoom Team Chat API sends messages as an authenticated user, so they show up in Team Chat as if that person had sent them manually. The Zoom Plugin's API Selection Guide (in Anthropic's knowledge-work-plugins repository) gives examples such as `User: "Build #123 completed successfully"` and `User: "Reminder: Team meeting in 15 minutes"`, both attributed to the user. When a message should visibly come from a bot, the guide points to the other Zoom Team Chat interface, the Chatbot API, whose messages appear from your bot.